Injecting media, running headless and preprocessing are the purposes of the virtual devices in the Zoom Video SDK for Linux, as listed in the API reference of the Zoom plugin for Claude. Audio is injected through the virtual microphone `IZoomVideoSDKVirtualAudioMic`, video through `IZoomVideoSDKVideoSource`, and share content through `IZoomVideoSDKShareSource`. Headless use has a virtual speaker, `IZoomVideoSDKVirtualAudioSpeaker`. Video is preprocessed with `IZoomVideoSDKVideoSourcePreProcessor`, and share with `IZoomVideoSDKSharePreprocessor`. The two preprocessing names are capitalized differently: `PreProcessor` for video and `Preprocessor` for share.